Two pieces of an old Docker Compose install need attention when the compromised MCP tunnel in Claude Enterprise carried the banner "This is a beta tunnel." One is `.env`, which may still contain the previous token or key. The other is the daily renewal, which must be removed unless you reuse the directory, and such a tunnel's directory isn't reused. So take out the renewal and install the replacement tunnel in a new directory.